**Worked example: from memories to memory versions in one store**

Suppose a developer using the Claude Memory Stores beta API already has a memory store and wants to add a memory, review the store's memory versions and redact one of them. In the paths below, `{memory_store_id}` is the store's identifier and `{memory_version_id}` identifies one version.

The developer starts with the memories collection, which is nested under the store. A POST creates the memory, and a GET on the same path lists memories.

```
POST /v1/memory_stores/{memory_store_id}/memories
GET  /v1/memory_stores/{memory_store_id}/memories
```

To review versions, the developer goes back up to the store level, since the versions path does not pass through any individual memory. The segment `memory_versions` comes straight after the store's identifier. One GET lists versions, and a second GET with a version identifier retrieves a single version.

```
GET /v1/memory_stores/{memory_store_id}/memory_versions
GET /v1/memory_stores/{memory_store_id}/memory_versions/{memory_version_id}
```

Having picked a version, the developer redacts it by appending `/redact` to that version's path and sending POST.

```
POST /v1/memory_stores/{memory_store_id}/memory_versions/{memory_version_id}/redact
```

All five requests share the prefix `/v1/memory_stores/{memory_store_id}`. After it, the path continues with `memories` for the first two calls and with `memory_versions` for the other three, which are the list, retrieve and redact operations for versions.